Mei runs a teaching lab where students use Claude Code for short exercises. Some students ask Claude to repeat a check on a timer, and those repeats keep firing while the class has moved on to the next exercise. She wants recurring work switched off on the lab accounts.

The Claude Code environment variable `CLAUDE_CODE_DISABLE_CRON` handles this. Setting it to `1` disables session-scoped scheduled tasks. The `/loop` skill and `CronCreate` become unavailable, and any tasks that were already scheduled stop firing, including tasks already running mid-session.

Mei adds it under the `env` key of a settings file so that it applies every time `claude` runs:

```json
{
  "env": {
    "CLAUDE_CODE_DISABLE_CRON": "1"
  }
}
```

Anyone who depends on an existing scheduled task should know beforehand that it will stop as well.